IAM actions in the `aws-external-anthropic` namespace mark the edge of the API that Claude Platform on AWS offers. Each supported route is paired with one of them: `POST /v1/messages` with `CreateInference`, `GET /v1/models` with `ListModels`, `POST /v1/files` with `CreateFile`, and so on. A public Claude API route with no such pairing is not available on Claude Platform on AWS, and the platform's gateway denies requests sent to it.